The status-report skill in Anthropic's Operations plugin gives Claude extra instructions for when a project tracker connector, written in the skill as the placeholder `~~project tracker`, is connected. In that case Claude is told to pull project status, completed items and upcoming milestones automatically. It is also told to identify at-risk items and overdue tasks.